The Guru MCP Server links Claude to "the same governed context your teams use," in the words of Guru's listing in the Claude marketplace. Claude and a company's teams therefore draw on one shared body of context, according to Guru. The listing claims this link ensures responses with three qualities: they are consistent, cited and explainable.